A developer building a command-line tool that drafts release notes finds that one call to Claude isn't behaving as he expects. So far he has scattered `fmt.Println` statements around the Go code, and he wants to know whether the library has any help of its own for troubleshooting.

The Anthropic Go SDK provides `option.WithDebugLog(nil)`, a request option that might be helpful while debugging. It comes from the `github.com/anthropics/anthropic-sdk-go/v2/option` package. Request options in this SDK can go on the client or on one request, so he can choose how widely to apply it.

```go
// For the whole client
client := anthropic.NewClient(option.WithDebugLog(nil))

// Or for the one suspect call
message, err := client.Messages.New(ctx, params, option.WithDebugLog(nil))
```

In the second form, `params` is the `anthropic.MessageNewParams` value for the release-notes request under investigation.